Kenji is designing a dashboard for a shipping broker and wants a small colored label beside each execution of the firm's Managed Agents deployment, showing how it began. Before choosing colors he needs to know how many labels there can be.

The answer is two. The Claude API beta's Deployment Runs reference defines `BetaManagedAgentsTriggerType`, which states what triggered a deployment run:

```
BetaManagedAgentsTriggerType = "schedule" or "manual"
```

The value `"schedule"` marks a run fired by the deployment's cron schedule, its timetable for recurring runs. The value `"manual"` marks a run that was started manually by creating a session directly against the deployment. Kenji maps each lowercase string to a label, writes them exactly as shown, and needs one color apiece.